The troubleshooting checklist for Claude prompt caching, the feature that reuses a stored prompt prefix, includes four checks on content, position, timing and size:

- Cached sections must be identical from one call to the next.
- Explicit breakpoints, meaning `cache_control` markers on content blocks, must stay in the same locations.
- Each call must arrive within the cache lifetime, which is 5 minutes by default.
- The cached prefix must contain at least the minimum number of tokens, a threshold that depends on the model and the platform.